A solutions consultant is scoping a client project and needs one trustworthy list of the calls that Zoom offers for its quality management product, without reading through a whole documentation tree. Anthropic's knowledge-work-plugins GitHub repository has such a list. Under `partner-built/zoom-plugin` sits the Zoom plugin, a Claude plugin for planning, building, and debugging Zoom integrations, and its rest-api skill includes this reference file:

```
partner-built/zoom-plugin/skills/rest-api/references/quality-management.md
```

The file describes itself as the "Authoritative endpoint inventory for Quality Management" and says that it mirrors the official Zoom API Hub OpenAPI document for that product area. The consultant can open it and read each Zoom Quality Management API operation with its method, endpoint path, summary, and operation ID, sorted into the Evaluations and Interactions groups.